**Regular and irregular paths in the Zoom Rooms API: a comparison**

Paths in the Zoom Rooms API do not all follow one pattern. Three groups from the inventory in the partner-built Zoom plugin's `rooms.md` file show the range.

**Workspace assets follow a collection-and-item layout.** GET on `/workspaces/assets` lists all assets and POST creates one. A single asset lives at `/workspaces/assets/{assetId}`, where GET reads it, PATCH edits it and DELETE removes it. Two paths cover five operations.

**Floor maps use three unrelated paths.** Each action has its own:

```
POST   /workspaces/floormap/files
GET    /workspaces/locations/{locationId}/floor_map
DELETE /workspaces/{locationId}/background
```

The POST call both adds and updates a workspace floor map, the GET call retrieves a location's floor map, and the DELETE call removes the map. The spelling shifts from `floormap` to `floor_map`, and the deletion path ends in `background`, with no mention of a map.

**Room Apps has only one operation.** `POST /rooms/controller/apps/config`, operation ID `ConfigZoomRoomControllerApps`, configures Zoom Room Controller apps. The tag lists no read or delete call.

The floor map paths cannot be derived from one another, so they have to be looked up. The plugin's reference says that its methods and paths are generated from the official Zoom API Hub `paths` object and that it is the file to use for endpoint discovery and inventory. It reserves the skill's `../examples/` folder for orchestration patterns and says not to treat it as the canonical source of path names.